A redacted advisor model in Claude Managed Agents (beta) is one whose advice the agent can read but the client cannot. The advisor is a model that the session's primary thread consults mid-turn, and Claude Opus 5.6 (`claude-opus-5-6`) is a redacted one. The agent gets the complete advice server-side, while every client surface shows this as the message content:

```json
[{"type": "redacted"}]
```

Clients are not allowed to send `redacted` blocks. An event that contains one is rejected with a 400.